**Zoom WebSocket close codes in the Zoom plugin's connection reference**

The WebSocket connection management reference belongs to the websockets skill of the partner-built Zoom plugin, found in Anthropic's knowledge-work-plugins GitHub repository. It lists five common close codes, the numbers reported when a Zoom WebSocket connection ends, each with a meaning and an action:

| Code | Meaning | Action |
|---|---|---|
| 1000 | Normal closure | Clean shutdown |
| 1001 | Going away | Server shutting down, reconnect |
| 1006 | Abnormal closure | Network issue, reconnect |
| 1008 | Policy violation | Check token validity |
| 1011 | Internal error | Server error, retry later |